**Peering numbers in Zoom Phone: which endpoints?**

They are under the Provider Exchange tag of the Zoom Phone API, which has five operations in the Phone reference of the Zoom plugin in Anthropic's knowledge-work-plugins repository. Four share the path `/phone/peering/numbers`: GET lists peering phone numbers, POST adds them, PATCH updates them and DELETE removes them. The fifth lists carrier peering phone numbers on a separate path.

```
GET    /phone/peering/numbers           listPeeringPhoneNumbers
POST   /phone/peering/numbers           addPeeringPhoneNumbers
PATCH  /phone/peering/numbers           updatePeeringPhoneNumbers
DELETE /phone/peering/numbers           deletePeeringPhoneNumbers
GET    /phone/carrier_peering/numbers   listCarrierPeeringPhoneNumbers
```

The base URL for all five calls is `https://api.zoom.us/v2`.